Claude Science computed a nine-loop scattering amplitude from a simple prompt, according to Anthropic's announcement of December 15, 2026, which listed it as an example of the product's use in physics. The calculation went one loop past the previous record. A physicist who had helped set that earlier record verified the result.